**Q: If one tool on my MCP server has a bad input schema, does Claude Code drop the whole server? And what counts as bad?**

Only the offending tool is excluded; the rest of the server's tools carry on. While loading a server's tools, Claude Code tests each input schema against two rules that the Claude API enforces:

- Every top-level property name has 1 to 64 characters, drawn only from ASCII letters, digits, `_`, `.`, and `-`. A property called `file path` fails because of the space.
- The schema validates against the JSON Schema draft 2020-12 meta-schema. This test is skipped when the schema declares another dialect.

Breaking either rule is enough. One exception: while feature flag fetching is on and the flags haven't arrived, the tool is not excluded.